Mei is connecting her bakery's ordering site to a mapping service. She keeps a dozen browser tabs open, hunting for the current reference pages and copying snippets into her notes so that the code she writes matches what the service expects today.

With Claude Code, Anthropic's agentic coding tool, she can leave that lookup to the tool. Claude Code can search the web. When it needs documentation or the latest API references, it can look them up for her. Mei could say, "Look up the latest API reference for the mapping service and add delivery distance to the checkout page." Claude Code finds the reference online, and because it also reads her codebase and edits files, it can apply what it found in her project.